**Q: One factory function has to return either Google Cloud client for Claude in PHP. Can both branches share the same construction call?**

Give each branch its own. In the Anthropic PHP SDK, `Anthropic\Vertex\Client`, for Claude Models on Google Cloud (Google managed), is created through the static method `::fromEnvironment()`. The client for the Anthropic managed offering, `Anthropic\GoogleCloud\Client`, is created with `new`:

```php
$client = new Anthropic\GoogleCloud\Client(workspaceId: $workspaceId);
```

That second branch brings two more things to track. `Anthropic\GoogleCloud\Client` is in beta, and it requires `google/auth` as a soft dependency, so install that package wherever the branch can run. Its workspace ID may also come from the `ANTHROPIC_GOOGLE_CLOUD_WORKSPACE_ID` environment variable.